**How to change, replace or destroy an `anthropic_beta_bedrock_memory_store`**

This resource of the Anthropic Terraform provider (public beta) manages a memory store on Amazon Bedrock, a named container for agent memories. Destroying or replacing the resource deletes the store, so the provider guards against both by default.

*Know the default.* A basic block sets the required `name` and, optionally, a `description`. It leaves `deletion_protection` at its default of `true`, and Terraform then refuses to destroy or replace the store.

*Check whether your edit forces a replacement.* The `backend` argument says where the store's memories are kept. Leaving it out or setting it to null means `{"type": "managed"}`, and when it is given, its nested schema requires `managed`. It can't be changed after create, so configuring a different value destroys and re-creates the resource. The `betas` list behaves differently: it holds extra values for the `anthropic-beta` header, sent in addition to `managed-agents-2026-04-01` (always sent) and the provider's `betas`, and changing only this list updates the resource in place.

*Turn protection off in its own step.* To destroy or replace the store, set the flag to `false` and apply that change first:

```terraform
resource "anthropic_beta_bedrock_memory_store" "example_beta_bedrock_memory_store" {
  name                = "User Preferences"
  description         = "Per-user preferences and project context."
  deletion_protection = false
}
```

*Carry out the destroy or replacement.* Do this only after the previous change has been applied.

*Recover from a rejected beta value.* If the API stops accepting a value in `betas`, correct the list and run:

```shell
terraform apply -refresh=false
```